**Expected a business tool, received a wait call**

A request to the Claude Messages API insists on a tool call, and the response calls the wait tool from async tools instead of one of the application's own tools. This outcome is possible because a forced choice can pick the wait tool. The feature at work is forcing tool use. It combines with async tools only where the chosen model, together with the thinking setting on the request, permits tool use to be forced.